Statistical power analysis for a protocol drafted with Anthropic's clinical-trial-protocol-skill is handled by a Python utility script included with the skill in the anthropics/healthcare repository. The skill's own file listing describes the script as "validated". Its path is `scripts/sample_size_calculator.py`, and it is the only script listed under the skill's utility scripts. Professional biostatistician review is not replaced by the skill's generated protocols, according to the README.